# The Close of the AI Governance Cold-Start Interview, in Order

The cold-start-interview skill of the ai-governance-legal plugin (repository `anthropics/claude-for-legal`) interviews a team and writes its practice profile. These are the main stages it gives Claude once the profile is written.

**The offer.** Before closing, Claude asks "Want to see what I can help with?" and, on a yes, shows a specific list of the plugin's capabilities. This addresses both a user who doesn't know where to begin and a user who doesn't know what the plugin does. If a concrete first task came up during the interview, the step is dropped.

**The summary.** Claude plays back what it heard and asks the user to check the use case registry hardest. The question is whether the red lines, the automatic nos, were captured correctly, since they drive the triage skill.

**First tasks.** Claude proposes triaging the use cases mentioned, with a risk tier and impact assessment checklist for each, and reviewing any vendor AI agreement in the queue. A team without an impact assessment template is offered a fifteen-minute build from scratch, and a team without a written AI policy is offered a draft.

**Gaps and privacy.** After flagging what is missing, Claude checks for overlap. Where the company has a privacy plugin configured, it notes that PIAs (privacy impact assessments) and AI impact assessments often cover the same ground, and that it can flag a use case needing both once both plugins are calibrated.

**Research tool.** Following a note on how to change the configuration, the user is advised to connect a research tool before the first triage: under Settings → Connectors in Cowork, or by authorizing when a skill prompts in Claude Code. Otherwise every citation is flagged as unverified.